**What happens if a field shows up both as a flag and in the YAML on stdin? I'd expect `ant` to throw a conflict error.**

The `ant` CLI for the Claude API merges the two inputs instead, and the flag's value takes precedence. This command for the beta agents resource creates an agent named `Night Shift Agent`, with `model` and `system` taken from the YAML:

```bash
ant beta:agents create --name "Night Shift Agent" <<'YAML'
name: Research Agent
model: claude-opus-5-6
system: |
  You are a research assistant. Cite sources for every claim.
YAML
```

The rule is the same for a JSON document. The CLI also doesn't filter the document down to fields that have flags. It sends every field, including nested ones that no flag matches.